**Mutter, Tint2, Xvfb: which one does what?**

All three belong to the graphical side of a Claude computer use environment, which runs on Linux. Xvfb supplies the virtual X11 display server that renders the desktop interface. Mutter is the window manager, and Tint2 is the panel; those two make up the lightweight desktop UI.

The combination gives Claude a consistent graphical interface to work against. Claude receives what the display renders as screenshots, and it controls that desktop through mouse and keyboard actions such as `left_click` and `type` from the `computer_toolset_20260801` toolset. Your application performs those actions and captures the screenshots, as Claude has no direct connection to the display.